**Q: A teammate told me the Zoom UI Toolkit won't join unless the config includes a passcode. True?**

It isn't. For the Zoom Video SDK UI Toolkit, `sessionPasscode` is optional, and so is `sessionIdleTimeoutMins`. The session configuration requires three fields: `videoSDKJWT`, `sessionName` and `userName`. There are also settings for debug mode, the web endpoint and language. The ui-toolkit skill of the Zoom plugin in Anthropic's knowledge-work-plugins repository sets this out, and its minimal example joins with no passcode:

```javascript
const config = {
  videoSDKJWT: "YOUR_JWT",
  sessionName: "test-session",
  userName: "User",
  featuresOptions: {
    video: { enable: true },
    audio: { enable: true }
  }
};

uitoolkit.joinSession(document.getElementById("container"), config);
```

The skill says the JWT must be generated on your server, with the SDK secret never exposed client-side.